You can make terminal Claude Code sessions connect to Remote Control automatically by editing a settings file, without opening `/config`. Your user settings file, `~/.claude/settings.json`, works for this, with one exception: a `false` from a source with higher precedence keeps auto-connect off. Other locations, such as managed settings or a project's settings, behave differently, so placement matters. The key to add is `remoteControlAtStartup`, with the value `true`:

```json
{ "remoteControlAtStartup": true }
```

Remote Control then lets you reach those local sessions from claude.ai/code or the Claude app.